Writes start failing while reads still work on a Docker Compose install of self-hosted Claude Managed Agents. That may be a short window, because a full disk can stop PostgreSQL within minutes and take reads down too. Session volumes and the database share Docker's disk, so look at its usage right away, for instance with `df -h` on Linux. The status code that should prompt this check is `529`. If space remains, retry, since load on the server could be the cause.